You send a batch of test requests to a Claude Platform workspace and find that Anthropic's calls to your encryption key don't line up with them one by one. Nothing is wrong. With Enterprise Frontier Safeguards, which is in beta, Anthropic's calls show up after the key has taken effect, but there isn't a call per request. That is the normal appearance of a customer-managed key's audit log.